**After an admin disables Claude for multi-workspace Enterprise Grid channels**

An admin can turn Claude off for Slack channels that several workspaces share within one Enterprise Grid. Once that is done, someone who mentions `@Claude` in such a channel can receive a notice rather than a response to the request. Claude Tag, Claude's app for Slack, words that notice as "Claude is off in channels shared across your Slack workspaces".